Pasting a webpage or Google Doc link into a Slack message sometimes gets the answer that Claude can't reach it. That reply means two routes were both closed: the admin hasn't allowed the site for this channel, and, where the file sits behind your personal login, you haven't let Claude use your claude.ai connectors. With the applicable route open, the link becomes readable. Claude Tag, Claude in a Slack workspace, handles pasted links by this rule.